At the end of a weekend hackathon, the builder of a trivia-night question generator wants to return a borrowed laptop with none of her `ant` CLI setup left on it. She ran `ant auth logout` and was surprised that the profile still remembered her workspace.

Claude Platform's CLI has two levels of sign-out. A profile is the name under which a sign-in is stored, and plain logout removes only the active profile's stored credentials. The profile keeps its organization and workspace, which suits someone who will sign in there again.

```bash
ant auth logout
```

For the borrowed laptop she needs the broader form. It revokes the tokens on the server and removes every profile and credential, organization and workspace settings included:

```bash
ant auth logout --all
```